Priya leads a four-person engineering team at a freight booking company. In one week, her engineers write application code, type commands at a terminal, look after a server, and work with a cloud service, all for the same workflow platform, Temporal. She wants one add-on for Claude that spans those jobs.

The Temporal plugin in the Claude plugin marketplace fits that range. Its listing describes it as a "Comprehensive skill for the entire Temporal lifecycle" and names four areas: developing applications, using the Temporal CLI (its command-line interface), running and managing Temporal Server, and working with Temporal Cloud. Each of her team's weekly jobs matches one of those areas.

To get it, Priya opens claude.com/marketplace/plugins/temporal and selects "Add to Claude", which opens in a new tab.